Whether a SPIFFE trust domain has a publicly reachable HTTPS discovery endpoint helps decide how its signing keys get to Anthropic for Claude API federation. With such an endpoint, Anthropic can read the OIDC discovery document there, provided the address meets Anthropic's URL field constraints; this is `discovery` mode. Without one, export the JSON Web Key Set (JWKS) and register it on the Workload Identity Federation issuer directly, which is `inline` mode.